Grant writers at a conservation nonprofit start every session with their drafting agent by pasting in the same recap: which funders prefer short narratives, which budget template to use, and what went wrong last time. The agent runs on Claude Managed Agents, and without the recap it acts as if it has never met them.

That is the default behavior. Each Managed Agents session opens with a fresh context, and whatever state the agent built up is gone when the session ends.

A memory store, a beta feature, replaces the pasted recap. It is a collection of text documents that outlives any single session. The developer creates a store and attaches it when each session is created, since a running session can't have a store added. Notes the agent saves during Tuesday's session are still there for Friday's.